**Q: I keep seeing rejected rules named like `allow_<host>_<port>` that my agent never asked for. Where do they come from, and are they held against the session?**

NVIDIA OpenShell creates them. For every connection it denies, it files a draft rule of its own, named `allow_<host>_<port>`, that covers that host and port with any method and path.

In the `openshell-policy` quickstart in anthropics/claude-quickstarts, the reviewer is the service that decides on the network rules agents propose. Because nobody asked for these drafts, the reviewer rejects each one without a proof (`gateway_draft`), and it does not count the draft against the session.